The Metricool Social Media Management plugin for Claude includes three skills. They are `metricool-best-time`, which gives the best days and hours to post on each network, `metricool-get-started`, which sets up Metricool and gets to a first result, and `metricool-insights`, which reports how the user's accounts are doing in Metricool.